The head of a three-person startup selling online cooking classes has a question before adopting a new tool. She owns the business, one colleague writes the software, and another handles day-to-day operations. She wants to know which of them a Claude connection to their Paytm account is meant for.

The Paytm Payment Gateway listing on the Claude marketplace answers that it is "Built for merchants, developers, and operations teams." Her startup has one person in each of those three groups, so the stated audience includes the owner, the programmer and the operations colleague alike.

The same listing describes the role that Claude takes on: "Claude becomes your payments co-pilot - it works directly with your Paytm merchant account." In the listing's account, Claude works with the merchant account itself once that account has been connected.